**Hi all! Our Owner says the connector for our Claude Enterprise MCP tunnel is added, and I volunteered as the tester. I'm not technical. Does it just start working for me, or is there a button somewhere?**

There's a button. Open your own connector settings in claude.ai, locate the connector that the Owner added for the tunnel, and click **Connect** to sign in. The Owner adding the connector under **Organization settings > Connectors** is a separate step and doesn't complete that sign-in for you. Once you're signed in, ask Claude to use one of that connector's tools, and tell the engineer right away so that they can check the `mcp-proxy` log on the Docker Compose host within 2 minutes of the call.